**`call-handling-patterns.md` in the Zoom Plugin**

`call-handling-patterns.md` is a reference file in the phone skill of the Zoom Plugin, a partner-built Claude plugin kept in the anthropics/knowledge-work-plugins GitHub repository. The file describes Zoom Phone call handling API patterns: the endpoints, the supported extension targets, common subsettings, an implementation pattern and points where the API may drift. The plugin as a whole is for planning, building and debugging Zoom integrations. The file's path in the repository is:

```
partner-built/zoom-plugin/skills/phone/references/call-handling-patterns.md
```